**A guard to add in front of JSON parsing and strict tool calls**

Code written for Claude Opus 5.5 may hand structured outputs directly to a parser, or run a strict tool use call as soon as it arrives. With Claude Opus 5.6, that path needs a check on the stop reason and a way to handle failure, because a response occasionally doesn't match its schema. On Amazon Bedrock, the mismatch surfaces as an error. Otherwise the response can carry a stop reason that Claude Opus 5.5 doesn't use: `schema_enforcement_failed`.